A data security manager at a marketing agency reminds staff by email to think before uploading files to Claude, but she can't see what is actually uploaded. The agency is on Claude Enterprise.

Two integrations built on the Claude Compliance API focus on sensitive data. BigID gives security teams visibility into every file shared with Claude and pinpoints which sensitive attributes are present the moment a risky file is uploaded. Akto gives visibility into Claude Enterprise chats, files, connectors and projects across AI agents, MCP (Model Context Protocol) servers and human users, and detects prompt injection, sensitive-data exposure and policy violations.

BigID suits her question about files, and Akto also covers chats, connectors and projects. To use either, the Primary Owner enables the Compliance API, which no other role can do. An access key is then created and the instance is connected to the platform.